**Only the newest assistant turn has to stay intact, right?**

*I've read the Claude API's error text closely. It protects thinking blocks "in the latest assistant message", so I figure older turns are mine to rewrite. Correct?*

The wording is narrower than the rule. Here is the full 400 error:

```text
messages.{i}.content.{j}: `thinking` or `redacted_thinking` blocks in the latest assistant message cannot be modified. These blocks must remain as they were in the original response.
```

Although it says `latest`, the block that was edited, reordered, or dropped from a run of blocks can sit in any assistant turn of the conversation. Send every assistant turn back as it arrived, old ones included. When the error appears, compare all of the assistant turns with the original responses rather than the last one alone.